**Helping the Model Context Protocol Without Authoring a Change**

The Model Context Protocol (MCP) is an open source project, and much of the work that keeps it healthy involves no edit to the specification, the docs or an SDK. Four kinds of help fall into this category.

The first is review. A Specification Enhancement Proposal (SEP) is the document through which a change to the protocol itself is put forward. Open SEPs need readers, and so do the draft pull requests against the specification. Commenting on a pull request requires no invitation or role.

The second is bug reproduction. When someone reports a bug, another contributor can attempt to make it happen again. The project counts this as a contribution in its own right, even though the person doing it writes no fix.

The third is pre-release testing. MCP SDKs have release candidates, and contributors can test those candidates against the draft specification.

The fourth is writing conformance scenarios. These are kept in a dedicated GitHub repository, `modelcontextprotocol/conformance`, at https://github.com/modelcontextprotocol/conformance. Scenarios matter directly to the proposal process: a Standards Track SEP that has observable protocol behavior cannot reach Final status until it has one. The requirement is tied to both conditions, the Standards Track type and the observable behavior. A person who writes such a scenario therefore supplies something that the proposal needs in order to finish.